**I accepted all the defaults while deploying Claude Opus 5.6 in Microsoft Foundry. What is my deployment called, and where does that name go in a request?**

With the default naming it is `claude-opus-5-6`, since a deployment takes its model ID as its name unless you choose a custom one. Requests identify the deployment through the `model` parameter, which is spelled `Model` in C# and Go. A Python example:

```python
from anthropic import AnthropicFoundry
from azure.identity import DefaultAzureCredential, get_bearer_token_provider

client = AnthropicFoundry(
    resource="example-resource",
    azure_ad_token_provider=get_bearer_token_provider(
        DefaultAzureCredential(), "https://ai.azure.com/.default"
    ),
)

message = client.messages.create(
    model="claude-opus-5-6",  # the deployment name
    max_tokens=1024,
    messages=[{"role": "user", "content": "Hello!"}],
)
print(message.content)
```

Should you later create a deployment with a custom name in the Foundry portal, send that name in place of the model ID.